**Q: Checking something before I rely on it: `created_at` on a Claude Tag Slack channel stays fixed while the channel's ID stays the same, yes?**

Yes. In the `anthropic_beta_claude_tag_slack_channels` data source of the Anthropic Terraform provider, `created_at` (String) does not change for as long as the channel's `id` does not. It records the time the channel was set up, by whichever route that happened.

The guarantee is tied to the `id`, the identifier starting with `slch_`, and that identifier can be replaced. A channel that is not configured can get a new `id`, and a channel that is removed and set up again also has a new one. The promise that `created_at` holds steady does not reach across such a change.